**My Claude Code plugin's path is `./commands/deploy.md`, with no `..` anywhere. I thought only paths like `../something` count as escaping the plugin directory. Why is it rejected?**

Spelling is only one of the tests. Claude Code refuses a component path that points outside the plugin as written, such as `../shared-utils`, and it also refuses a symlink that leads outside the plugin, unless the marketplace symlink rules permit that link. A clean-looking path can therefore fail when it is a symlink. In that case the message names the real destination:

```text
commands path escapes plugin directory: ./commands/deploy.md — it resolves to /home/user/shared/deploy.md, outside the plugin directory
```

Following symlinks on declared paths began in v2.1.257; earlier versions judged only how the path was spelled.